**Running a bundled Node.js script from a slash command**

To have a Claude Code plugin command call a Node.js script bundled with the plugin, the author writes a bash-execution line in the command's Markdown file. It invokes `node`, reaches the script through the `${CLAUDE_PLUGIN_ROOT}` environment variable, and forwards the first argument as `$1`:

```markdown
!`node ${CLAUDE_PLUGIN_ROOT}/scripts/script-name.js $1`
```

The leading `!` and the backticks mark the text as a shell command to run. In the examples of plugin-dev's command-development skill (anthropics/claude-plugins-official), this form is called the plugin script execution pattern.